**Making a named step the parent of a beta sessions call (Anthropic TypeScript SDK)**

*I want a span called `summarize_issues` in my trace with the Claude work underneath it. What's the pattern?*

Get a tracer, open an active span, and await the SDK call inside its async callback. This example sends a `user.message` event through `client.beta.sessions.events.send`, where `client` is your `Anthropic` instance and `session` is an existing session:

```typescript
import { trace } from "@opentelemetry/api";

const tracer = trace.getTracer("my-service");

await tracer.startActiveSpan("summarize_issues", async (span) => {
  try {
    await client.beta.sessions.events.send(session.id, {
      events: [{ type: "user.message", content: [{ type: "text", text: "Summarize the open issues" }] }],
    });
  } finally {
    span.end();
  }
});
```

Placing `span.end()` in `finally` closes the span whether the call succeeds or throws. Nesting also needs a registered context manager, `AsyncLocalStorageContextManager`.